# Writing tool definitions that Claude API tool search can find

A tool marked `defer_loading: true` stays invisible to Claude until a search matches it, so the words in its definition determine whether it gets loaded. This guide applies to both tool search variants, which run on Claude 4.5 and later models.

**Four places hold searchable text.** The regex variant and the BM25 variant each look through tool names, tool descriptions, argument names and argument descriptions. An argument called `location` is therefore searchable, and so is the description written for it.

**The variants receive different input.** The regex variant is enabled with this entry in `tools`:

```json
{ "type": "tool_search_tool_regex_20251119", "name": "tool_search_tool_regex" }
```

Claude fills its `pattern` field with a Python `re.search()` expression, up to 200 characters long, and not with a sentence. Matching ignores case, so capitalization in a description makes no difference. The BM25 variant uses this entry:

```json
{ "type": "tool_search_tool_bm25_20251119", "name": "tool_search_tool_bm25" }
```

Here Claude puts natural language in the `query` field, with a ceiling of 500 characters.

**Common regex patterns show which wording gets matched.**

- A bare word: `"weather"` hits any tool whose name or description includes that word, so a forecasting tool is found by this pattern when its text says "weather".
- A wildcard: `"get_.*_data"` picks up `get_user_data` and `get_weather_data` together, since both names follow one template. A sibling named `fetch_order_data` would not match by name.
- An alternation: `"database.*query|query.*database"` accepts the two words in either order, so "Query the database" and "Run a database query" both qualify.